After an upgrade, Osei's checks pass cleanly, yet the plan proposes destroying a resource he never touched. The resource is created only when an agent's effort is high:

```hcl
count = model.effort == "high" ? 1 : 0
```

Anthropic Terraform provider 0.2.0 (2026-12-15) made `model.effort` an object, written `effort = { high = {} }`, instead of a string. A comparison with a string that hasn't been edited gives no error from `validate` or `plan`. Its result is simply fixed: `model.effort == "high"` is now always `false`, and `model.effort != "low"` is always `true`. Osei's `count` evaluates to 0, so Terraform plans to destroy the resource it is on.

The fix is to replace the comparison with `model.effort.high != null`. Because nothing flags these comparisons, the first plan after upgrading from 0.1.0 should be read before it is applied.